**Sending a schema held as a PHP array to the Claude API**

Suppose a PHP application has a JSON schema that came from a file, an OpenAPI spec or runtime code, and Claude's reply must conform to it. With Claude structured outputs, the schema stays a plain associative array and gets two layers of wrapping. The inner layer takes the array as `schema`, the outer layer takes the inner one as `format`, and the messages call receives the outer one. In the Claude PHP SDK these layers are `JSONOutputFormat::with()` and `OutputConfig::with()`.

```php
// $schema is an associative array holding the JSON schema
$message = $client->messages->create(
    maxTokens: 1024,
    messages: [['role' => 'user', 'content' => 'Extract the email: write to john@example.com.']],
    model: 'claude-opus-5-6',
    outputConfig: OutputConfig::with(format: JSONOutputFormat::with(schema: $schema)),
);
```